**After forking the On-Call Kit, is there anything I should keep comparing with the original repo?**

One file: `CLAUDE.md`. The README of Anthropic's On-Call Kit (anthropics/oncall-kit) calls it the one file worth diffing occasionally against upstream, meaning the original repository, because it holds the kit's safety rules. `CLAUDE.md` is also where the README points for the kit's fixed division of labor, in which Claude gathers evidence, proposes, verifies and communicates, while humans decide what to mitigate and when. Beyond that file, the kit is reference code, and a fork is expected to diverge as the team's playbooks grow.